**Handwriting transcription with Claude**

Handwriting transcription is one of the tasks that Claude performs on images through its vision capability. The Claude Cookbook recipe "How to transcribe documents with Claude", which uses `claude-opus-5-5` and the Anthropic Python SDK, sent an image of handwritten school notes with the prompt "Transcribe this text. Only output the text and nothing else." The output was plain text that kept the numbered lists and line breaks of the notes. It opened with "Levels of Cellular Organization", followed by "1) Cells group together to make tissue."